An engineer at a freight-tracking company edited the configuration of a self-hosted Managed Agents server to get alerts about risky agent sessions. Now he is clicking through console screens to learn what he mistyped.

Settings errors for risk detection, the feature that reviews sessions and emails about high-risk ones, are written to the server log. On Docker Compose, read it with:

```
docker compose logs migrate cma-server
```

On Kubernetes, use:

```
kubectl -n cma-server logs -l anthropic.com/role=server --tail=-1 --prefix
```

The `check-mail` command offers a second view: it also shows the errors that concern mail. Search the log before restarting anything, match the message to its fix, and make the change. Once the setting is corrected, restart the server.